**Worked example: clearing a session's runs on Docker Compose**

An operator runs self-hosted Claude Managed Agents with Docker Compose. An agent has used dynamic workflows (beta) to write scripts that start many agents, and the server is executing them as background workflow runs. The operator wants that work stopped.

She changes to the directory containing `docker-compose.yml` and lists the open runs:

```bash
docker compose exec cma-server sh -ec '
  case "$(uname -m)" in x86_64) plat=linux_amd64 ;; aarch64) plat=linux_arm64 ;; esac
  exec "/opt/cma-server/bin/$plat/cma-server" sched -config /etc/cma-server/config.yaml runs'
```

The `case` line picks the binary directory inside the container: `linux_amd64` when `uname -m` prints `x86_64`, and `linux_arm64` when it prints `aarch64`.

The list gives her the session ID and the run IDs. Had she wanted to stop only one run, she would have put `end-run <session-id> <run-id>` where `runs` stands. She wants all of this session's runs gone, so she uses `--all`, filling in the real session ID:

```bash
docker compose exec cma-server sh -ec '
  case "$(uname -m)" in x86_64) plat=linux_amd64 ;; aarch64) plat=linux_arm64 ;; esac
  exec "/opt/cma-server/bin/$plat/cma-server" sched -config /etc/cma-server/config.yaml end-run <session-id> --all'
```

She accepts that none of these runs can be picked up again. She also knows that the agent in that session could begin another run later. Since the session isn't needed anymore, she saves the files worth keeping and archives it, which prevents that.